**Server tools, the MCP connector and programmatic tool calling beside async tools**

Server tools, the MCP connector and programmatic tool calling work with async tools on the Claude Messages API, but with limits. Their own calls can't be async. An async call is one that your application answers first with a `tool_result` whose `status` is `"running"` and later with a second `tool_result`. The three features can still appear in a request that has async custom tools. When they do, specific rules govern what your application sends next, such as allowing only `tool_result` blocks in the `user` message while one of their calls is unfinished.